Before the first curl request to Claude Managed Agents (beta `managed-agents-2026-04-01`), the shell gets two pieces of preparation: the key is exported, and the common `-H` options are collected in one bash array. Later requests pull all the options in by expanding that array, which is named `HEADERS`, with the expression `"${HEADERS[@]}"`:

```bash
export ANTHROPIC_API_KEY="your-api-key"
HEADERS=(-H "Content-Type: application/json" -H "x-api-key: $ANTHROPIC_API_KEY"
  -H "anthropic-version: 2026-10-21" -H "anthropic-beta: managed-agents-2026-04-01")

curl -X POST https://api.anthropic.com/v1/sessions \
  "${HEADERS[@]}" \
  -d '{"agent": "agent_abc123", "environment_id": "env_abc123", "async_tools": {"type": "enabled"}}'
```